Claude Fable 5 and Claude Mythos 5 sit in the same tier as Claude Fable 5.1, with equal limits and equal per-token pricing. Cache reads are the exception: they cost $1 per million tokens (MTok) on these two models, against $0.25 on Claude Fable 5.1. Both remain served under the IDs `claude-fable-5` and `claude-mythos-5`, but `claude-fable-5-2` is preferred for anything new.